A shared helper function might add the same fields to every Claude request that an application sends. Before that helper is pointed at Claude Haiku 5.5, three of those fields should be dropped, because requests to this model should omit them. The fields to remove are:

```
temperature
top_p
top_k
```

The Claude Haiku 5.5 migration guide describes the code changes involved in moving to the model.